Restarting the pods is what puts a replacement connect token to use when a secrets tool has written it into the existing Secret of a Helm-installed Claude Enterprise MCP tunnel. Check beforehand that the new token is really in that Secret, and make sure the leaked one is never written there again. Afterward, wait for the old pods to disappear and for every new pod to be Ready, which means connected. To cause the restart, apply a change that sets `tunnel.tokenVersion` to any new value.